Tomás is branching on a value that can be one of several kinds, and his instinct is to raise an exception when a kind he doesn't recognize arrives. The CLAUDE.md of anthropics/anthropic-sdk-typescript lists throwing on an unknown union member as a common mistake. A union member is one of the alternatives that a TypeScript union type allows.

The guide's pattern is to handle the known cases in a `switch`. Where a missed member would cause a bug, the `switch` ends with a call to `checkNever`, which comes from `src/internal/utils/values.ts`:

```ts
switch (value) {
  // one case for each known member
  default:
    checkNever(value);
}
```

`checkNever` takes a `never`, so the code stops compiling when a known member is unhandled. At runtime it does nothing, so a member unknown to the types raises no exception there.